**Someone on my team said "just use WAG" for our MCP auth. What is that, and can I turn it on today?**

WAG is short for workload authorization grant, a part of agent identity in Claude Managed Agents. With it, an agent accesses an MCP server under its own identity instead of borrowing yours, and you never create, store or rotate a token or secret for that connection. The design is based on the Workload Authorization Grant draft specification, `draft-carleton-workload-authz-grant`.

Whether you can use it right away depends on your organization. The feature is in beta and available by request only, so someone has to ask for access at claude.com/form/workload-authorization-grants if that hasn't been done already.